Two brothers run an Etsy shop of leather wallets, belts and key fobs. Orders come in steadily, yet neither can say which products really make money, and they suspect that a few barely cover themselves. No sale is planned; they want a view of the shop as it is priced today.

The profit-by-listing skill gives that view. Part of the Sale & Profit Check for Etsy plugin in the Claude marketplace, it shows profit and margin for each Etsy listing at the current price, after Etsy fees and cost. Results are ordered lowest first, so the weakest earners sit at the top, where the brothers will read them before the rest. The skill is meant for a seller who asks which listings make money or who wants a margin report.